**Q: Estimating sprint work: several services need Claude Sonnet 5.6, and one is already on Claude Sonnet 5.5. Is that one any easier?**

Yes. For Messages API code, Claude Sonnet 5.5 is the starting point with the fewest steps; other starting models need more. Plan around these points:

- **Thinking:** it can't be disabled on Claude Sonnet 5.6.
- **Conversation history:** edits to earlier turns return errors by default.
- **Effort:** this parameter controls how much the model thinks, and its default drops from `high` to `medium`.
- **Cost:** the price per token is the same as on Claude Sonnet 5.5.

The first two are the biggest changes. You also replace `claude-sonnet-5-5` with the ID for your platform, which is `claude-sonnet-5-6` on the Claude API.